Tomás owns a bicycle repair shop and does his own bookkeeping on Sunday evenings. Looking through the Claude marketplace for help with his numbers, he comes across an Intuit plugin that mentions reconciling accounts and running a balance sheet. It sounds useful, but the talk of "client books" and "firm permissions" makes him unsure it was meant for someone like him.

The plugin he found is Intuit Accountant Suite, and its listing points him elsewhere. It ends with the line: "Running a small business? Use Intuit QuickBooks instead." Intuit Accountant Suite is described in terms of bringing client books and firm permissions into Claude and switching between clients in one conversation, which is the work of someone handling books for others. Tomás runs one small business of his own, so Intuit QuickBooks is the product the listing directs him to.